A solar-panel installer keeps its cluster configuration under Argo CD, so a saved change is running before anyone has finished their coffee. Its engineer must fix the identifier that links Claude to the job-quoting tool, and the fix has to wait until new credentials are in place.

Correcting the domain or ID of a Claude Enterprise MCP tunnel requires an edit that stays undeployed for a while. Argo CD's automated sync deploys each edit immediately, so the order on Argo CD is:

1. Turn off automated sync.
2. Write down the current value of `setup.skip`, then set `setup.skip` to `false`.
3. Have an Owner read the values on the correct tunnel's page, and change `tunnel.domain` or `tunnel.id` without deploying.

Wherever no Argo CD instructions exist for a step, the engineer follows the Helm instructions.